A wedding planner is nervous about letting software rearrange her week. Moving a florist call can push a venue walkthrough, which can collide with a cake tasting, and she doesn't want to learn about a chain of moved appointments after the fact.

Reclaim.ai's listing in the Claude marketplace addresses this concern. It states that all calendar changes are drafted for the user to review holistically, meaning the proposed edits can be considered together rather than one at a time. It adds that the user has the option to see the optimized schedule visually before applying it. For the planner, the florist call, the walkthrough and the tasting would appear as drafts she can check as a set. Among the tools the listing names are `get_pending_changes` and `apply_changes`.